Seeing `model is not supported` as you save an agent can mean that your self-hosted Claude Managed Agents server can't read the provider's model list, where it finds models newer than its release. What to inspect depends on `inference.provider`. For `bedrock` (Amazon Bedrock), check the list permissions and `inference.list_models`. For `anthropic` (the Claude API), check whether `ANTHROPIC_BASE_URL` names a gateway, because that gateway might not serve the list. An unreadable list is one possible cause, not the only one.